**Q: I'm on a MacBook with Docker Desktop and my teammate uses a Linux host. Do we both need to change ownership of the agent identity key folder for our self-hosted Claude Managed Agents Compose stack?**

You can skip the ownership change, because Docker Desktop on macOS is exempt. Your teammate needs it unless they use rootless Docker, the other exemption.

If the archive has a `compose` directory, both of you first move the key's directory into it:

```bash
mv agent-identity compose/agent-identity
```

Where the ownership change applies, run this in the directory that holds `agent-identity`:

```bash
sudo chown -R root:root agent-identity
```

After the Compose file and settings file edits, finish the setup with `docker compose up -d` from the Compose file's directory instead of a restart.